**Q: I pass `--include-hook-events` to Claude Code, so every hook should emit `hook_started`, right? My parser waits forever for one from `PreCompact`.**

No, that assumption doesn't hold for every event. Even with `--include-hook-events` (which requires `--output-format stream-json`), some hook events never produce `hook_started`. `PreCompact` is among them, along with `Notification`, `SessionEnd` and `PostCompact`.

For these events, Claude Code gives you two narrower signals. It emits `hook_progress` while a command hook that runs for more than a second is producing output. It emits `hook_response` only when a hook that runs in the background finishes. Write your parser so that it doesn't wait for `hook_started` on these events, and doesn't expect `hook_response` unless the hook runs in the background.